**PKCE for Zoom mobile and single-page apps**

*I'm new to this. Can't I just ship the client secret inside my mobile app and skip this PKCE thing?*

No. The zoom-oauth skill in the partner-built Zoom plugin says PKCE is required for public clients. A public client is an app that cannot keep secrets, and the skill puts both mobile apps and single-page apps (SPAs) in that group. Backend servers, which can keep secrets, are called confidential clients instead. PKCE stands for Proof Key for Code Exchange (RFC 7636) and is pronounced "pixy". Its job, per the skill, is to prevent authorization code interception. Since your mobile app is a public client, it needs PKCE in its Zoom authorization flow.